**Pausing everything when you can't tell what was paused**

An administrator who couldn't query the server before restoring a self-hosted Claude Managed Agents database sees only the pauses that the backup contains. The safe response is to note agents whose `status.type` now reads `pausing` or `paused`, then pause every agent, archived agents included. Lifting a pause on an agent outside those notes requires certainty that it was unpaused before the restore. An administrator who did capture the list earlier re-pauses just the noted agents. Both cases continue with redoing forced stops and later changes like key revocations.